**Q: Our repo is private, so can I just put my Anthropic key in `.gitlab-ci.yml` for the Claude Code job?**

No. Never commit API keys or cloud credentials to your repository. With Claude Code for GitLab CI/CD (beta), always use GitLab CI/CD variables.

For the Claude API, go to **Settings** → **CI/CD** → **Variables** and add `ANTHROPIC_API_KEY` as a masked variable, protecting it as well if needed.

Where possible, use provider-specific OIDC so that there are no long-lived keys. On Amazon Bedrock, the job exchanges its GitLab OIDC token for temporary AWS credentials. On Google Cloud's Agent Platform, Workload Identity Federation lets the job impersonate a service account without a stored key. Neither provider uses `ANTHROPIC_API_KEY`.